**Q: To be cautious I planned to give Claude Tag one read-only tool and judge its value from that. Is that a fair test?**

It will probably undersell what Claude Tag can do. Read-only connectors, the credentials that let Claude look things up in your tools from Slack, are most useful in combination.

Suppose someone asks why errors rose after a change shipped. A complete answer joins the ticket, the deploy and the error rate, and that answer needs all three systems connected. With only one of them available, Claude can't draw the other two into its reply. For a more representative trial, think about the questions your team asks across tools and connect the set of systems those questions depend on.